**Decision guide: where to bind an @Claude identity profile**

An identity profile is a reusable bundle of policy for @Claude, the agent that answers `@Claude` tags in a connected chat surface. Profiles are managed at claude.ai → admin settings → **Claude in Slack** → **Profiles**. The guidance below rests on the `config-guide` skill of the claude-tag-troubleshoot plugin.

**Which scopes are available?** There are three: the organization, a workspace agent scope, and a channel agent scope.

**The same policy is needed in several channels.** Bind one profile to each of those channel agent scopes. A single profile can be bound to many scopes, so no copies are needed.

**One channel needs several bundles of policy.** Bind them all to that channel agent scope, since one scope can have many profiles bound to it.

**A channel should have less than the organization grants.** A channel binding cannot achieve this. Profiles only add capabilities, and binding a profile to a channel agent scope cannot take away something already granted by an org-level profile. Before binding a profile at the organization level, consider that channel profiles will not be able to remove what it grants.

**Sessions need extra written guidance.** Use the profile's instructions addendum. It is optional free text, and it is appended to the system prompt.

**No extra wording is wanted.** Leave the addendum out, because a profile does not require one.